On the tunnel's page in claude.ai, the built-in expiry warning for a Claude Enterprise MCP tunnel watches connect tokens and certificate authorities (CAs) only. It triggers 30 days ahead of the expiry of the last valid one. The server certificate is never part of it. Because the trigger is the last valid credential, an install whose token or CA is about to expire gets no warning for as long as a different install's token or CA runs longer. The warning also comes too late for the **Your own CA** option.